Marcus, a sales analyst, opens his connector settings in Claude and finds one Google Drive tool grayed out. He can't switch it on himself.

His organization uses a Claude Enterprise plan, and his role is set to "Custom." For such members, each connector tool has an effective ceiling, which is the stricter of the organization-wide tool policy and the highest grant among the member's custom roles. A grayed-out tool means that ceiling is "Blocked," and it gets there in two ways. Either the most permissive grant across all of Marcus's roles is "Blocked," or the policy set under Organization settings > Connectors is "Blocked."

In the second case the role grant makes no difference, because role grants can't widen access past the policy. His administrator should check the policy first, then the Connectors tab of the role editor for each role his groups carry.